# Where Google Cloud stops and Anthropic starts in Claude Models on Google Cloud (Anthropic managed)

Google Cloud has two offerings for Claude. The one named Claude Models on Google Cloud (Anthropic managed) is the Claude API itself, run by Anthropic and reached through your Google Cloud project. Two companies are involved, and account setup crosses between them more than once.

**Google Cloud's side: billing and access.** The purchase takes place in Google Cloud Marketplace, and the buyer needs permission to purchase there on the billing account. After clicking **Subscribe** on the listing and finishing the purchase flow, the buyer goes back to the listing and clicks **Manage on Console**, which leads to the Claude page in the Google Cloud console.

**Anthropic's side: the organization.** On that Claude page, **Activate** hands over to Anthropic's setup flow. The flow asks for a contact email address and mails a setup link to it. Anthropic sends setup and service notices to this address. When HIPAA readiness is enabled, Anthropic also records the address with the acceptance of the Business Associate Agreement (BAA). Setup produces a new Anthropic organization for the project. An organization the company already has, a Claude Enterprise organization included, stays separate from it.

**The crossing point: the Claude Console.** The Claude Console is served at `platform.claude.com`, but Google Cloud decides who enters. A click on **Open Claude Console** makes Google Cloud check IAM access first and redirect the browser afterward, signed in to the new organization. Among the three predefined IAM roles, `roles/claude.admin` on the project is the only one that passes this check. A Google page that says "Access blocked" is resolved by a Google Workspace or Cloud Identity administrator, who has to allow the Claude Console.